# Review of a Claude apps gateway configuration change

The change adds one environment variable to the gateway container and turns on `allowed_email_domains`. Its description says the pod can reach the identity provider (IdP) only through a forward proxy.

```bash
ANTHROPIC_VERTEX_BASE_URL=https://vertex.internal.example.com
```

**Comment 1: the gateway ignores this variable.** It doesn't read `ANTHROPIC_VERTEX_BASE_URL`, `ANTHROPIC_BEDROCK_BASE_URL`, or `ANTHROPIC_FOUNDRY_BASE_URL`, and it logs a warning when one is present. As written, model requests to upstreams of this provider that lack a `base_url` would reach the provider's default endpoint. Please copy the URL into the `base_url` key of each upstream named in the warning. If the URL isn't wanted, remove the variable.

**Comment 2: the proxy route needs a setting.** Add `oidc.use_proxy: true` to `gateway.yaml`, and state the gateway version. Before v2.1.227, the pod needs a direct route to every IdP endpoint instead. Also confirm that the pod resolves the IdP's hostname and that the proxy allows `CONNECT` to an IP address. If either fails, the proxy-only egress setup applies, and it needs v2.1.277 or later.

**Comment 3: test the email claim before merging.** A developer whose domain is rejected sees "Sign-in could not be completed" at `/oauth/callback`. The same page appears when id_token validation fails or when `email_verified` is explicitly `false`. No gateway setting overrides that last rejection, so unverified accounts must be fixed in the IdP. If this IdP sends email under a claim name other than `email`, add `oidc.email_claim` to the change.